**Q: I was reading test-failures.md in Anthropic's On-Call Kit and saw incident IDs like INC-101. Those are real Anthropic CI incidents, right?**

No. The file `skills/triage/references/test-failures.md` in the `anthropics/oncall-kit` repository is a worked example of a triage reference, meaning a playbook for diagnosing CI test failures. Its header says: "Everything below is fictional example content — replace it." That label covers the incident IDs and the counts attached to them, such as "seen 3×: INC-101, INC-118, INC-131". The file exists to show the structure. A team gets its real reference files from the Mine phase of `oncall-setup`, which drafts them in the same structure from that team's own incident history.